**The approved domains stopped working, but nobody touched them**

Developers at a travel-booking company report that the domains their administrator approved for the Claude Code sandbox no longer grant access. Hana, the administrator, rereads the approved list and finds it flawless. Her only recent edit was to the list of blocked domains.

That edit is the place to look. In the `sandbox` block of managed settings (the organization's deployed policy), Claude Code v2.1.283 or later suspends allow lists while the matching deny list is broken. As long as `network.deniedDomains` or any of its entries is invalid, Claude Code withholds `network.allowedDomains`, so the managed allowlist grants nothing.

File paths follow the same pattern. An invalid `filesystem.denyRead`, `filesystem.denyWrite`, or entry in either one causes both `filesystem.allowRead` and `filesystem.allowWrite` to be withheld. Hana restores the allowlist by correcting the deny list.